**OpenShell 0.1.2's docker driver: two containers per sandbox**

The docker driver of NVIDIA OpenShell 0.1.2 runs two containers for each sandbox, as the openshell-policy reference (anthropics/claude-quickstarts) found on Docker Desktop on Apple silicon. The workload runs non-root, with no capabilities and `network_mode=none`. A separate supervisor runs as `nobody` on a read-only root with host networking, and dials the gateway on the Docker host's loopback. On Docker Desktop that is the Linux VM's loopback, which the Mac cannot reach. For that reason openshell-policy uses a containerized gateway and ops container (`stack/openshell/`, `scripts/ops`).